**Anatomy of a file-backed `document` block in the Claude Messages API**

A content block is one item in a message's `content` list. A `document` block can point at a PDF or text document already stored with the Files API, which lets many requests share one upload instead of each sending the file again. The Python example assumes that `client` is an `anthropic.Anthropic()` client and that `uploaded` is the object returned by an earlier `client.files.upload()` call.

```python
response = client.messages.create(
    model="claude-opus-5-6",
    max_tokens=16000,
    messages=[{
        "role": "user",
        "content": [
            {"type": "text", "text": "Which risks does this plan identify?"},
            {
                "type": "document",
                "source": {"type": "file", "file_id": uploaded.id},
                "title": "Launch Plan",
                "citations": {"enabled": True}
            }
        ]
    }],
)
for block in response.content:
    if block.type == "text":
        print(block.text)
```

| Field | Role |
|---|---|
| `"type": "document"` | Marks the block as a PDF or text document. |
| `"source"` | Holds `"type": "file"` and the `file_id` of the stored file. |
| `"title"` | Optional; gives the document a name. |
| `"citations"` | Optional; `{"enabled": True}` turns citations on. |

The question travels beside the document in its own `text` block of the same user message. The reply arrives as a list of blocks in `response.content`, and the loop prints those whose `type` is `"text"`.

Two consequences follow from referencing a file by ID. The ID must belong to a file that has not expired, because a message naming an expired file fails. The request is also where charges arise: uploading, listing and deleting files are free, while file content used in a message is billed as input tokens.